**Q: Which field holds a Claude Tag Bundle's plugins, and where do I get the IDs?**

The field is `plugin_ids` in the Claude Tag API, which is in beta and available only to Claude Enterprise organizations. Several SDKs spell it differently:

| Language | Name |
| --- | --- |
| Java | `pluginIds` |
| C# | `PluginIds` |
| PHP | `pluginIDs` |
| Go | `PluginIDs` |

For the values, call the Plugins API, which returns your organization's plugin IDs. Its response is a paginated list, so go through the pages to see all of them. One condition applies: the Plugins API is not available to organizations with HIPAA readiness enabled.